**Twenty tools for working with Sentry from Claude**

Twenty tools make up one Claude marketplace connector's toolset, and they can be grouped by name. Nine begin with `find_`: `find_organizations`, `find_teams`, `find_projects`, `find_issues`, `find_releases`, `find_tags`, `find_errors`, `find_transactions` and `find_dsns`. Three begin with `get_`: `get_issue_details`, `get_event_attachment` and `get_doc`. Another three begin with `create_`: `create_team`, `create_project` and `create_dsn`. Two begin with `update_`: `update_issue` and `update_project`. The remaining three are `whoami`, `analyze_issue_with_seer` and `search_docs`. Together these 20 belong to the Sentry connector for Claude.